Suppose a team that still runs `claude-sonnet-5-5` is asked by a colleague for written material on the model's safety testing. Safety evaluations for Claude Sonnet 5.5 are documented in one place together with the decisions about deploying the model. That document is called the Claude Sonnet 5.5 system card, and it can be read at https://www.anthropic.com/document/claude-sonnet-5-5-system-card.